**Successful requests, broken product blurbs**

Nothing appears in the error log of a PHP craft marketplace, yet since its move to Claude Sonnet 5.6 some listings have no blurb. The code was written for Claude Sonnet 5.5 with thinking off. It treats the start of each response as the answer and keeps the token cap tight.

Claude Sonnet 5.6 always runs adaptive thinking, and three of its behaviors can break such code without any API error:

- A response can start with `thinking` blocks, so the first block may not be the answer.
- Thinking counts toward `max_tokens`, named `maxTokens` in PHP and Java and `MaxTokens` in C# and Go.
- The model's progress updates between tool calls come back empty by default.

The developer needs to update how responses are read so that leading `thinking` blocks are expected, and to review `maxTokens` now that thinking shares it.